**Design note: exporting scheduled task transcripts through the Claude Compliance API**

*Context.* A Claude Enterprise organization has decided to keep the transcripts of its Cowork scheduled task runs in the cloud. A transcript is the record of prompts, responses, and tool calls and results in one session with Claude. The Compliance API serves cloud transcripts through its read-only remote session endpoints. The open question is what should trigger the export.

*Option rejected: react to Activity Feed events.* An event-driven exporter would watch the Compliance API's Activity Feed for task changes. The feed cannot support this. When a user creates, edits, or deletes a scheduled task, nothing is recorded there. The sessions that disappear along with a deleted task also leave no entry in the feed.

*Option rejected: export on demand.* Fetching a transcript only when someone asks for it assumes that the transcript is still there. A user is free to delete a task at any time. That action deletes the sessions started by the task's runs, and they cannot be recovered through the Compliance API afterward. A request that arrives after the deletion finds nothing to fetch.

*Decision: export on a regular schedule.* A recurring job reads the remote session list and saves the transcripts that the organization must keep. The job authenticates with a Compliance Access Key carrying the `read:compliance_user_data` scope.

*Remaining exposure.* A session that starts after one export and is deleted with its task before the next export is never saved. The interval between exports sets the size of that gap.